Matching identifiers across plant exports carries less risk when the mildest cleanup comes first and the process goes no further than it has to. Whitespace is trimmed first because manual exports are full of trailing spaces. Case is folded next, for comparison only, then punctuation is normalized, lost leading zeros are restored, and finally a revision suffix is stripped. These five increasingly aggressive steps make up the normalization ladder in `join-keys.md`, a reference of Claude for Manufacturing's `data-consolidate` skill.